Before a long weekend, the engineer behind a ski-resort concierge bot posts her Claude API cost findings in the team channel. A colleague could easily treat the table of cost levers as a checklist and start with row one, which happens to be a model downgrade.

The `/claude-api cost-optimize` report guards against this with a required caption on the shortlist table: "ranked by savings ceiling, not application order". The rows are sorted by how much each lever could save at most, and that ranking differs from the sequence in which the diffs go in. The diffs follow their own order: free wins that don't lower quality (such as prompt caching) first, then effort and budgets, then model choice. A model change can top the table and still be applied last, because it trades away capability.